The data processor for Azure-hosted Claude models in Microsoft Foundry is Anthropic, and Anthropic is also the company that operates the inference, the work of running the models on requests. This holds even though the models are hosted on Azure and billed through Azure. Anthropic set out this division of roles for the hosted on Azure option of Claude in Microsoft Foundry.